# Inventory sheet: supported models, grouped by family

Teams that run several agents can check their model IDs against this sheet before configuring permission policies in Claude Managed Agents. A permission policy has the type `auto`, `always_ask` or `always_allow`, and it determines which calls can run across the agent toolset (`agent_toolset_20260401`), MCP toolsets (`mcp_toolset`) and custom tools.

| Family | 4-series IDs | Other supported IDs |
| --- | --- | --- |
| Opus | claude-opus-4-8, claude-opus-4-7, claude-opus-4-6, claude-opus-4-5-20251101 | claude-opus-5-6, claude-opus-5-5, claude-opus-5 |
| Sonnet | claude-sonnet-4-6 | claude-sonnet-5-6, claude-sonnet-5-5, claude-sonnet-5 |
| Haiku | claude-haiku-4-5-20251001 | claude-haiku-5-5 |
| Fable | none | claude-fable-5-2, claude-fable-5-1, claude-fable-5 |
| Mythos | none | claude-mythos-5-2, claude-mythos-5-1, claude-mythos-5, claude-mythos-preview |

The table holds twenty IDs, six of them from the 4 series. Only two carry a date suffix, claude-opus-4-5-20251101 and claude-haiku-4-5-20251001, so copy those in full.

Record the platform beside each agent as well. Four platforms offer the feature, each in beta: the Claude API, Amazon Bedrock, Claude Platform on AWS, and Claude Models on Google Cloud (Anthropic managed). Some behavior differs on Amazon Bedrock. The beta header is `managed-agents-2026-04-01`.

A final column should track stored data. Sessions are stateful resources whose transcripts persist until you delete them. Managed Agents isn't eligible for zero data retention (ZDR), and the one exception is self-hosted Managed Agents under Legacy ZDR.